**Which actions sit behind `/v1/compliance/review/...`?**

*I maintain our route-to-permission inventory for Claude Platform on AWS, and these paths are unfamiliar. What are they, and what authorizes each?*

They make up the Safety Cases API, which your team uses to review messages flagged by automated safety monitoring. Four IAM actions with the `aws-external-anthropic` prefix cover five routes:

| Route | Action |
| --- | --- |
| `GET /v1/compliance/review/cases` | `RevealAccountComplianceReviewCases` |
| `GET /v1/compliance/review/cases/{id}` | `RevealAccountComplianceReviewCases` |
| `GET /v1/compliance/review/notices` | `RevealAccountComplianceReviewNotices` |
| `GET /v1/compliance/review/items/{id}` | `RevealAccountComplianceReviewItem` |
| `POST /v1/compliance/review/cases/{id}/respond` | `RespondToAccountComplianceReviewCase` |

All four are account-scoped and take `Resource: "*"`.